# Five beliefs about Claude API errors, corrected

**"A 400 always points at my request body."** An organization setting can be responsible. Fable 5/5.1/5.2, Mythos 5/5.1/5.2 and Claude Opus 5.6 (unless the organization is authorized) return a 400 on every request when the organization is set to zero data retention (ZDR) or to retention below 30 days. A model without the requirement, such as `claude-opus-5-5`, works; turning retention on is the user's choice to make.

**"A wrong model name is a bad request."** A mistyped model ID gives a 404. Compare the string with a valid ID like `claude-opus-5-6`.

**"I have to code my own backoff for rate limits."** The Anthropic SDKs retry 429 and 5xx errors by themselves. The `max_retries` option, 2 by default, adjusts that behavior.

**"`thinking: {type: "disabled"}` is a safe default."** Opus 4.8 and Opus 4.7 take it. Claude Opus 5.6, Claude Opus 5.5, Claude Sonnet 5.6, Claude Sonnet 5.5 and Fable 5/5.1/5.2 respond with a 400. On the Fable models listed, the correct request contains no `thinking` parameter.

**"I can force a tool call with `tool_choice`."** The types `any` and `tool` are rejected with a 400 by the 5.5 and 5.6 versions of Claude Opus and Claude Sonnet, and by the 5.1 and 5.2 versions of Claude Fable and Claude Mythos. On these models, send the setting below and mention the tool by name in the prompt:

```json
{"tool_choice": {"type": "auto"}}
```

`strict: true` yields arguments that fit the schema, and structured outputs are an alternative.